**`web_fetch_api_settings` (Compliance API settings update)**

`web_fetch_api_settings` is the update type that says an organization's web fetch API setting was changed. It appears in the `updates` array of a `ClaudeOrganizationSettingsUpdated` activity returned by `GET /v1/compliance/activities`. Its `current_value` and `previous_value` are optional, and each is an object or null rather than a plain boolean. This type is distinct from `web_search_api_settings`, which covers the web search API setting.